**A recipe importer fails on its "maybe empty" field**

A developer runs a recipe importer that turns blog posts into JSON records. Some posts give no cooking time, so the schema marks that field with `nullable`. After the model ID changed to `claude-sonnet-5-6`, every request came back as a 400 error.

The importer uses structured outputs, the Claude API feature that holds a response to a schema. With structured outputs or strict tools, Claude Sonnet 5.6 returns a 400 error for most keywords that aren't part of JSON Schema, and `nullable` is one of them. The developer removes such keywords. For a field that can be empty, the replacement is an `anyOf` listing the original schema and a null branch:

```json
{
  "anyOf": [
    { "type": "string" },
    { "type": "null" }
  ]
}
```

Here `{"type": "string"}` stands for the field's original schema. The same fix applies to tools marked `strict: true`.